**The `-r` flag, borrowed in spirit from `jq -r`**

`-r` is shorthand for `--raw-output` in `ant`, the CLI for the Claude API. It works the way `jq -r` does: a result that is a string prints with no quotes around it.

```bash
ant models retrieve --model-id claude-opus-5-6 --transform id -r
```

The `--transform id` part selects the `id` field, and the output reads `claude-opus-5-6` without quotation marks. The flag is separate from `--format raw`, which prints the response body's raw JSON bytes.